**Q: I'm new to this and writing a terminal app with the Claude Agent SDK in TypeScript. Can people either pick a numbered choice or just type their own reply when Claude asks something?**

Yes, one small parser handles both for `AskUserQuestion`, the tool Claude uses for clarifying questions. Split the reply on commas, convert valid numbers into option labels, and join those with `", "`. If no valid number turns up, use the typed text as the answer:

```typescript
function parseResponse(response: string, options: any[]): string {
  const indices = response.split(",").map((s) => parseInt(s.trim()) - 1);
  const labels = indices
    .filter((i) => !isNaN(i) && i >= 0 && i < options.length)
    .map((i) => options[i].label);
  return labels.length > 0 ? labels.join(", ") : response;
}
```

Typing `1,2` yields the first two labels, while `jquery` comes back unchanged. When a question has `multiSelect` set, prompt the user to enter numbers separated by commas.